**Counting all the tokens in a Claude API usage result**

To rank models by consumption, the Claude Cookbook adds four categories for each result: new input, Claude's output, tokens cached for reuse, and cached tokens that were read. Three of them are top-level fields in Admin Messages Usage API (`usage_report/messages`) results: `uncached_input_tokens`, `output_tokens` and `cache_read_input_tokens`. The cached-for-reuse count sits one level down, in the `cache_creation` object, split between `ephemeral_1h_input_tokens` and `ephemeral_5m_input_tokens`. A Python function that does the same sum:

```python
def total_tokens(result):
    created = result.get("cache_creation", {})
    return (
        result.get("uncached_input_tokens", 0)
        + result.get("output_tokens", 0)
        + created.get("ephemeral_1h_input_tokens", 0)
        + created.get("ephemeral_5m_input_tokens", 0)
        + result.get("cache_read_input_tokens", 0)
    )
```